**Decision guide: can this Claude deployment move to API version `2026-10-21`?**

Anthropic recommends running on the latest Claude API version whenever possible. Of the three released versions (`2023-01-01`, `2023-06-01` and `2026-10-21`), the latest is `2026-10-21`. Whether a deployment can adopt it depends first on the platform, then on the model, and finally on what the requests contain.

**Which platform serves the requests?** Version `2026-10-21` is offered on all of these:

- the Claude API
- Claude Platform on AWS
- Claude Models on Google Cloud (Anthropic managed)
- Claude Models on Google Cloud (Google managed)
- Microsoft Foundry

**Is the platform Amazon Bedrock?** There the answer depends on the model. Claude 4.7 and later models on Bedrock support `2026-10-21`. A deployment that calls an earlier Claude model on Bedrock should stay on the API version it uses today. A team that runs both Claude 4.7 and an earlier model on Bedrock thus makes the decision separately for each. Claude Platform on AWS and Amazon Bedrock are separate entries in the availability list, and the Claude 4.7 condition is attached to Bedrock.

**Do the Messages API requests set sampling parameters?** Version `2026-10-21` removes `temperature`, `top_p` and `top_k`. Any request that includes even one of them gets a 400 error, whichever model it names, so no choice of model avoids the change. These fields have to be deleted from request bodies before the version changes.

A deployment on a listed platform, or on Bedrock with Claude 4.7 or later, is eligible to upgrade, and its remaining work lies in adapting requests and response handling to the new version.